Giving one Claude Code subagent an effort level of its own is done in the subagent's definition. A reviewer subagent, for example, can carry its own level instead of relying on the fallbacks that apply to subagents with no level set. Two things can still win over that choice: `CLAUDE_CODE_EFFORT_LEVEL` in the environment, and an effort parameter that Claude passes for a single invocation. The setting to add to the definition is the `effort` field.